**How do I get Claude's reply bit by bit instead of waiting for the whole thing?**

*I'm new to the Claude Messages API. My chat UI sits blank until the full answer comes back. Is there a way to show words as they're produced?*

Yes. Set `"stream": true` when you create the Message. The Messages API then sends the response incrementally using server-sent events (SSE), a format in which the server pushes a sequence of named events over an open HTTP connection.

The stream isn't limited to visible text. It delivers deltas, meaning small incremental updates, for text, for tool use and for thinking. Your UI can append each text delta as soon as it comes in, so the user sees the reply grow while Claude is still generating it.